Eight skills and a connection to xsolla.mcp.kapa.ai make up a Claude marketplace plugin for Xsolla integrations. Two of the skills concern Xsolla Login (login-setup and login-styling), and the other six are shop-setup, merchant-setup, catalog-design, headless-checkout-integration, webhooks-impl and production. The connector pointing to xsolla.mcp.kapa.ai is called Xsolla Docs, and the plugin that bundles it with these skills is the Xsolla AI Toolkit.